Custom tools in Claude Managed Agents are tools that your application runs, and permission policies apply to them just as they do to the agent toolset and MCP toolsets. The difference lies in who acts on the result. Because your code executes the tool, your code has to honor the outcome: read `evaluated_permission` on the `agent.custom_tool_use` event and run the tool only if the call is allowed. Under `always_allow`, the default for custom tools, the call is delivered to your application marked `allow`.